**Assessing a target's market and customers**

Questions about how big a target's market is, how fast it grows and how the company stands against competitors belong to one part of due diligence. So do customer concentration, retention and NPS (Net Promoter Score), pricing power and contract structure, the sales pipeline and backlog, and how effective the go-to-market effort is. Market size is framed as TAM/SAM/SOM, and market share is checked alongside competitive positioning. Anthropic's dd-checklist skill, in the private-equity plugin of anthropics/financial-services, groups all of these under Commercial Due Diligence.